A request in the Model Context Protocol (MCP) specification 2026-07-28 is a message sent from the client to the server to initiate an operation. Like every message exchanged between MCP clients and servers, it MUST follow the JSON-RPC 2.0 specification. Its shape, in TypeScript notation, has three required fields and an optional `params` object:

```typescript
{
  jsonrpc: "2.0";
  id: string | number;
  method: string;
  params?: {
    [key: string]: unknown;
  };
}
```